Fatima builds scheduling tools for a theatre company. Her agent session uses an external tool server, and she wants to know how the API represents that server asking a human for something, and which human it is asking.

In the beta Managed Agents API on Amazon Bedrock, this is an MCP elicitation request, typed as `BetaManagedAgentsBedrockMCPElicitationRequest`. It is a request from an MCP server to the person who created the session. The type has a single variant:

```
BetaManagedAgentsBedrockMCPElicitationRequest = BetaManagedAgentsBedrockMCPElicitationURLRequest
```

For a session that Fatima created, she is the person being asked. For one that the stage manager created, the request is addressed to the stage manager. Because `BetaManagedAgentsBedrockMCPElicitationURLRequest` is the only variant, her code has just one form of request to recognize. The answer has its own type, `BetaManagedAgentsBedrockMCPElicitationResponse`.